In a wedding-gallery builder, an image-resizing command runs past its limit and gets killed. The app passes the timeout text along exactly as it passes ordinary output, so nothing in the conversation flags the step as unsuccessful.

For the Claude API's bash tool (`bash_20250124`), a timeout message belongs in an error `tool_result`. A `tool_result` is the block the application uses to answer Claude's `tool_use` request, and it travels in a `user` message:

```json
{
  "role": "user",
  "content": [
    {
      "type": "tool_result",
      "tool_use_id": "toolu_01A09q90qw90lq917835lq9",
      "content": "Error: command did not finish within 30 seconds",
      "is_error": true
    }
  ]
}
```

The `tool_use_id` matches the `id` of the `tool_use` block that asked for the resize. The `content` states what occurred, including the 30-second limit. Setting `is_error` to `true` is the part the gallery builder was missing, because it marks the tool call as failed.